**If we bring certificates of our own to an MCP tunnel in Claude Enterprise, does setup still go through Anthropic's certificate API?**

Using your own certificates is the exception to that dependency. Otherwise `setup`, the setup component of the tunnel stack that connects a private Model Context Protocol (MCP) server to claude.ai, uses the tunnel certificate API, and that API is in beta. In a typical install, `setup` creates the server certificate for the proxy (`mcp-proxy`) and the certificate authority (CA) that signs it. It then adds the CA to the tunnel with a setup token so that Anthropic can verify the certificate, and scheduled runs renew the certificate. Your own CA and server certificate have to follow the tunnel's certificate requirements.